The request-size chart for a legal-drafting startup's backend went flat overnight. Dana traced it to her own HTTP handler, a class that inspects each outgoing Claude request and only measured bodies of one .NET content type:

```csharp
if (request.Content is StringContent) { /* measure the body */ }
```

Version 13.10.0 (2026-11-17) of the Anthropic C# SDK changed the type that custom HTTP handlers see from `StringContent` to `ByteArrayContent`, so that sending each JSON request allocates less memory. That type change left the bytes and headers the same. Dana only needs to update her test:

```csharp
if (request.Content is ByteArrayContent) { /* measure the body */ }
```

A separate change in 13.10.0 also affects handlers: most bodies stopped escaping most non-ASCII text as `\uXXXX`, so she should read them as UTF-8.